**Comparison: Two Groups of Tools in the Dext Connector for Claude**

The Dext connector is a read-only connector on the Claude marketplace, built for accounting and bookkeeping firms. It handles questions on client data health, VAT and Corporation Tax (CT) positions, aged debt, workflow and team capacity, for one client or for a whole portfolio. Its listing names 24 tools, which can be sorted by name into two groups.

| | Client, practice and account tools | Tax and ledger tools |
|---|---|---|
| Count | 14 | 10 |
| `list_` tools | `list_checks`, `list_flows`, `list_insights` | `list_invoices`, `list_aged_payables`, `list_aged_receivables`, `list_assets`, `list_journals`, `list_wages_journals` |
| `get_` tools | `get_client_activity`, `get_client_stats` | `get_ct_estimate`, `get_vat_return`, `get_xero_bank_balances` |
| `client_` tools | `client_access`, `client_list`, `client_managers`, `client_users` | None |
| Others | `check_account_config`, `colleague_time_spent`, `organisations`, `practice_users`, `submit_feedback` | `invoice_lookup` |

The names in the first group refer mostly to clients, colleagues, checks, flows and insights. Those in the second refer to tax figures and accounting records.

Most names in the second group echo the feature area that the listing calls ledger detail. That area takes in invoices, aged payables, aged receivables, fixed assets, journals and wages journals. It also includes live bank balances, which the listing ties to clients connected to Xero. One tool name, `get_xero_bank_balances`, carries the name of that software.